Before approving a new Claude plugin for his engineering group, Tobias, a platform administrator at a logistics company, wants to know which outside service it talks to. The plugin is Circle Skills, a Claude marketplace plugin for building stablecoin apps with USDC payments, cross-chain transfers, wallets and smart contracts.

The answer is on the plugin's listing under "What's included." Alongside the individual skills, there is one entry named "Circle," and the listing says it connects to api.circle.com. Tobias writes that hostname in his review notes as the destination of the plugin's included connection. The other listed items, such as bridge-stablecoin and fund-agent-wallet, are skills, while "Circle" is the entry that names a connection, and the address given for it is api.circle.com.